Comparing the two request bodies in Anthropic's cURL tool-use example for the Claude Messages API shows a single changed field. The model is `claude-opus-5-6` both times, `max_tokens` is 16000 both times, and the full `tools` definition is sent again with the result. What the second body adds is two turns after the original question:

```json
{"role": "assistant", "content": [
  {"type": "text", "text": "Let me check the weather."},
  {"type": "tool_use", "id": "toolu_abc123", "name": "get_weather", "input": {"location": "Paris"}}
]},
{"role": "user", "content": [
  {"type": "tool_result", "tool_use_id": "toolu_abc123", "content": "72°F and sunny"}
]}
```

The field that receives them is `messages`.